**When Claude Code summarizes an unattended conversation**

About an hour without a request, on a computer that stays awake that long, can lead Claude Code to summarize a conversation. Four more things must be true. The context must be at the token threshold (default 200,000), and the conversation must use the one-hour prompt cache TTL. `autoCompactEnabled` must be on, and for VS Code or the desktop app `precomputeCompactionEnabled` can't be `false`. The session must be an interactive terminal, the VS Code chat panel, or a desktop Code tab session that's local or over SSH. Meeting all five makes idle compaction apply by default.